The Team Chat token management example in the partner-built Zoom plugin, which is kept in Anthropic's knowledge-work-plugins GitHub repository, lists what a Zoom Team Chat API app should store. It names three values, kept separately for each user:

- `access_token`
- `refresh_token`
- `expires_at`

The third value, `expires_at`, is recorded as an absolute timestamp, meaning a fixed point in time at which the token expires.